**Q: I'm setting up the spreadsheet side before I run anything. What columns will I get if I follow the CSV example in the Zoom plugin for Claude?**

You get nine fields per meeting. The plugin's usage reporting guide flattens each meeting from Zoom's report API before building the CSV. Seven fields are copied under their own names: `id`, `uuid`, `topic`, `start_time`, `end_time`, `participants_count` and `host_email`. Two are adjusted: `duration` is renamed `duration_minutes`, and `has_recording` is converted to the text 'yes' or 'no'.

```javascript
const flatMeetings = meetings.map(m => ({
  id: m.id,
  uuid: m.uuid,
  topic: m.topic,
  start_time: m.start_time,
  end_time: m.end_time,
  duration_minutes: m.duration,
  participants_count: m.participants_count,
  host_email: m.host_email,
  has_recording: m.has_recording ? 'yes' : 'no'
}));
```